**Grouped `tool_result` blocks and the follow-up response**

`tool_result` blocks hold the outputs of tools that Claude requested through the Claude API. When the blocks for all of a turn's parallel calls travel together in one user message, Claude can answer in a single follow-up response. A Claude Cookbook recipe published March 5, 2025 recorded this with `claude-sonnet-5-5`: after the `get_weather` and `get_time` results were returned together, the next response read, "In San Francisco, CA it's 12:32 PM. The weather is sunny and 72°F."